**Questions and answers on editing slide XML with the pitch-deck skill**

*What does the PowerPoint XML Reference cover?*
This file, in the pitch-deck skill of the Pitch Agent plugin (anthropics/financial-services on GitHub), supplies OOXML patterns for connector lines, images, filled shapes, text boxes, chevrons and arrows.

*Can new shapes be built from those patterns?*
The document says no. Shapes, text boxes and images should come from python-pptx wherever its API allows, and the XML is for lookup and targeted modification. It cites the risk of shape ID collisions, because IDs must be unique on each slide.

*Should the sample colors be kept?*
Values such as `E67E22` and `D35400` are placeholders, and the template's brand colors replace them.

*Which elements move or resize a shape?*
A `<p:sp>` contains `<p:nvSpPr>`, where `<p:cNvPr id="..." name="..."/>` sits beside `<p:cNvSpPr/>` and `<p:nvPr/>`, and it also contains `<p:spPr>`. In the latter, `<a:xfrm>` holds `<a:off x="..." y="..."/>` for position and `<a:ext cx="..." cy="..."/>` for size. Both use EMUs, at 914400 per inch.

*What makes a connector horizontal?*
The setting is `cy="0"`, as in the straight connector pattern, which uses `prst="line"` and a solid-colored `<a:ln>`:

```xml
<p:cxnSp>
  <p:nvCxnSpPr>
    <p:cNvPr id="15" name="Straight Connector 14"/>
    <p:cNvCxnSpPr>
      <a:cxnSpLocks/>
    </p:cNvCxnSpPr>
    <p:nvPr/>
  </p:nvCxnSpPr>
  <p:spPr>
    <a:xfrm>
      <a:off x="500000" y="2500000"/>
      <a:ext cx="5000000" cy="0"/>
    </a:xfrm>
    <a:prstGeom prst="line">
      <a:avLst/>
    </a:prstGeom>
    <a:ln w="12700">
      <a:solidFill>
        <a:srgbClr val="E67E22"/>
      </a:solidFill>
    </a:ln>
  </p:spPr>
</p:cxnSp>
```

*How does a paragraph get a checkmark bullet?*
Each one receives `<a:pPr marL="342900" indent="-342900">` with two children: `<a:buFont typeface="Wingdings" panose="05000000000000000000" pitchFamily="2" charset="2"/>` and `<a:buChar char="&#252;"/>`. In Wingdings, that character is the checkmark.